**Q: I committed `allow` rules and `additionalDirectories` to `.claude/settings.json`. Everything in the repo carries over to the cloud, so why is Claude Code ignoring them?**

Being in the repo isn't enough for those two. In an Anthropic-hosted environment, a Claude Code cloud session starts without workspace trust, and both the `allow` permission rules and the `additionalDirectories` setting need that trust before they take effect. The file is in the clone, but those entries aren't used.

Other parts of the same file can still work. Hooks and the `deny` and `ask` rules apply when the session started with one repository and none was added since, except in Claude Tag sessions, cloud threads in a project, PR Steward sessions, and Approvals classifier runs.